**Unanticipated Problems in a Clinical Trial Protocol**

Anthropic's GitHub repository anthropics/healthcare includes a clinical-trial-protocol skill that drafts preliminary protocols for drug and device studies. In protocol Section 8.4, the skill defines a category called unanticipated problems (UPs) involving risks to participants or others, and it attributes the definition to OHRP/FDA.

An incident, experience or outcome counts as an unanticipated problem only when three criteria all hold. First, it is unexpected, meaning that its nature, severity or frequency is not described in the protocol, consent form, investigator brochure or device labeling. Second, it is related, or possibly related, to taking part in the research. Third, it suggests that participants or others face a greater risk of harm from the research than was previously known or recognized.

The category reaches beyond medical events. Two of the skill's seven examples are clinical: a cluster of similar adverse events that points to increased risk, and a single serious injury that was not anticipated. The other five concern how the study is run: a protocol deviation that increases risk to participants, a breach of confidentiality, loss of the study drug or device, a participant's complaint about research conduct that raises safety concerns, and an error in the informed consent process that affects participant rights or welfare.

Seriousness alone does not place an event in the category. An individual serious adverse event (SAE) that is expected and consistent with known risks remains an SAE and is not a UP. The skill also excludes protocol deviations that neither increase risk nor affect participant rights.